The **Rate Limit - Input Tokens** chart, on the Usage page of the Claude Console, plots three metrics for a given Claude API rate limit, such as the limit for each model. The first is the hourly maximum of uncached input tokens per minute. The second is the input tokens per minute rate limit that currently applies. The third is the cache rate, meaning the percentage of input tokens that were read from the cache.